The `/pre-meeting` skill of Anthropic's Claude for Financial Advisors plugin determines a household member's RMD (required minimum distribution) age in two steps. If the CRM gives an RMD age, the skill uses that one. Otherwise it goes by birth year: 73 for someone born 1951-1959 and 75 for someone born in 1960 or later. A member born before 1951 has already reached the RMD age.